**Which unfinished calls are ours to answer?**

An on-call engineer for a bike-share operator sees three unfinished tool calls in a Claude Managed Agents session with async tools, the beta feature (select models) that lets calls run while the agent continues. One call is still computing, one needs the app to confirm a station closure, and one needs a result from the team's worker in a self-hosted sandbox.

Two terms separate these cases. A call is **open** until it has a result, which describes all three. A call **waits on you** while it needs a confirmation or a result from your application or, in a self-hosted sandbox, from your worker.

Only the closure call and the worker call wait on the team. Each call that waits on you has to be answered when its event arrives.